Resumable Messages can be combined with `fallbacks`, the field for the Claude API's server-side fallback beta, which retries a request on another model after a safety classifier refuses it. When a fallback model takes over, it starts the interrupted text again. There is also an exclusion: no fallback runs on a request that resumes after `max_tokens` or after the server timeout.